**Building traces from events**

*I'm turning Claude Managed Agents events into spans for my tracing tool. What does the end-of-request event give me for linking and for marking failures?*

`span.model_request_end` carries both pieces. `model_request_start_id` holds an event ID, and `is_error` is a boolean flag. The event also has its own `id` and a `processed_at` timestamp:

```json
{
  "type": "span.model_request_end",
  "id": "sevt_456",
  "is_error": false,
  "model_request_start_id": "sevt_123",
  "model_usage": {
    "cache_creation_input_tokens": 0,
    "cache_read_input_tokens": 6656,
    "input_tokens": 3571,
    "output_tokens": 727
  },
  "processed_at": "2026-04-07T04:11:32.189Z"
}
```

Keep the two IDs apart: `sevt_456` identifies this end event, while `sevt_123` is the referenced ID. Map `is_error` to your span's status and attach the `model_usage` token counts as attributes.